Two pieces of software keep a bicycle repair chain going: a customer chat written against the Messages API and a parts-ordering agent on Claude Managed Agents. Both use Claude Sonnet 5.5 on the Claude API. When a supplier discontinues a brake pad, both need a new rule without starting over.

Mid-conversation system messages cover both cases, but the mechanism depends on the product. In the Messages API, the developer appends a message whose `role` is `"system"` to `messages`, at the point where the instruction should start to apply, such as right after the latest `user` turn:

```json
{"role": "system", "content": "Stop recommending the discontinued brake pad."}
```

In Managed Agents, the developer sends a `system.message` event. That event applies to its turn and every later one, and the agent's own `system` field cannot change during a session.